Fatima administers collaboration tools at a logistics company. Asked to get the AI assistant working in Slack, she spends an afternoon hunting through admin pages for the toggle that would clear "Claude isn't available for organizations with restricted compliance settings."

There is no such toggle. The message means that the Claude organization has a restricted compliance configuration, such as Zero Data Retention (ZDR). Claude Tag, the feature that answers mentions of Claude in Slack, retains channel memory and session transcripts, so it isn't available to organizations under that configuration. What Fatima can check is which Claude organization the workspace is paired to, because a company with more than one may have paired the wrong one. If the organization is the intended one, no setting lifts the restriction, and questions about its compliance configuration go to the account team.